The `env` key in a Claude Code settings file maps environment variable names to string values. When `env` sits in user settings (`~/.claude/settings.json`) or in the managed settings an organization deploys, Claude Code applies the values at startup. It applies them again in a running local session whenever a saved change alters the merged `env`, meaning the combined result of all settings files. Values from a file passed with the `--settings` flag are applied at startup.

```json
{
  "env": {
    "DISABLE_AUTO_COMPACT": "1"
  }
}
```